A junior developer creates one label in Linear through the API and sees an extra value come back beside the success flag. He asks whether he must store it. That value is `lastSyncId`. Linear GraphQL mutations take an `input` object and return this shape:

```
{ success, lastSyncId, <object> }
```

According to the `linear-api` skill reference in Anthropic's claude-tag-plugins repository, `lastSyncId` can be used with Linear's sync APIs for incremental replication, and it can be ignored for one-off calls. Creating a single label with `issueLabelCreate` is a one-off call, so he doesn't need to keep it, though he should always check `success`. The value would matter to him only if he were replicating Linear data incrementally through those sync APIs.